After spotting a customer's name on Anthropic's list of qualifying companies, a staff member at a video-captioning service opens the Claude Console to note which edition of the list she used. On her screen there is nowhere to enter it. Her teammate sees the field, but his edition isn't among the choices.

These are two separate problems with **Eligibility list version**, a Console control for Enterprise Frontier Safeguards (EFS) on Claude Platform.

When the control itself is missing, the Console can't record a list match. For a customer found on the eligibility list, mark the customer as eligible with the API instead.

When the control is present but the version that you matched against isn't shown under it, first match the customer against the newest eligibility list. Her teammate needs to repeat his check against that newest list before going further.